A hotel front-desk supervisor dislikes the greeting that her automated phone receptionist opens with, and she finds its voice a poor match for the property. She wants to rewrite the opening line and adjust its instructions.

With the Vapi MCP connector from the Claude marketplace, Claude can create and update Vapi assistants, the agents she builds on Vapi's voice AI platform. The parts Claude can set include prompts, voices, models and first messages, so the greeting and the voice are both within reach. The connector's assistant tools include:

- `list_assistants`
- `get_assistant`
- `create_assistant`

She can describe the new first message and the voice she prefers, and Claude works in her Vapi account to update the existing assistant or create a new one.